# Choosing an Anthropic Ruby SDK version for Amazon Bedrock or Vertex

The Anthropic Ruby SDK (`anthropic-sdk-ruby`) gained its cloud platform features over about a year. The oldest release that can serve a project depends on which endpoint or authentication method the project needs.

| The project needs | Added in | Release date |
|---|---|---|
| The `VertexClient` and `BedrockClient` class names | 0.1.0-beta.7 | 2025-05-15 |
| Vertex global region endpoint | 1.2.0 | 2025-07-18 |
| Bedrock API key authentication | 1.27.0 | 2026-04-01 |
| Vertex US multi-region endpoint | 1.28.0 | 2026-04-03 |
| Bedrock Mantle client | 1.30.0 | 2026-04-07 |

**On Vertex**, the two endpoints arrived far apart. The global region endpoint was supported from 1.2.0, while the US multi-region endpoint required 1.28.0. A third option, the Vertex EU region, followed in 1.33.0 (2026-04-10).

**On Amazon Bedrock**, API key authentication and the Mantle client were separate additions. A project on 1.27.0, 1.28.0 or 1.29.0 can authenticate with a Bedrock API key but has no Mantle client, which was created in 1.30.0. Version 1.34.0 (2026-04-14) then made the Mantle client use the auth header.

**For code older than May 2025**, check the class names first. Version 0.1.0-beta.7 renamed `Vertex::Client` to `VertexClient` and `Bedrock::Client` to `BedrockClient`, and the rename was marked as a breaking change.

**For a codebase that also uses Claude Managed Agents**, the floor moves up again. The Ruby SDK added Managed Agents API support in 1.31.0 (2026-04-08), one day after the Mantle client, so none of the releases in the table include it.